A user of the Arfiti plugin who wants the server's balance sheet in Claude gets it together with a reconciliation verdict, an earnings bridge and liquidity ratios that are labelled, plus a comparison if one is wanted. The output is prepared with format_balance_sheet.py, and the command that produces it in the Arfiti plugin is /balance-sheet.